**Q: My manager sees our Claude app's eval as scaffolding to delete once the prompt change ships. What's the case for putting it in version control?**

An eval is a set of inputs, a runner and a grader, and its usefulness comes from being run again. Three occasions are typical: trying the next model, testing against next quarter's traffic, and checking the next prompt rewrite. A committed eval is available for each of them, which is why `/claude-api build-eval` lists "Commit the eval" as its recommended choice.

Your manager is right in one situation. If this was a true one-off and nobody plans to rerun it, the "Don't commit" option fits. So the deciding question for your team is whether any rerun is expected.